**Q: A colleague told me the LSEG Financial Analytics Plugin only handles rates, bonds and currencies, so it's no use for stocks. True?**

That is mistaken. The plugin, which is partner-built and found in Anthropic's anthropics/financial-services repository, includes the `/research-equity` command. It generates an equity research snapshot with consensus estimates, fundamentals and price performance. The plugin also ships an `equity-research` skill, a package of domain knowledge that covers how to interpret IBES consensus, fundamental analysis and valuation metrics. The repository says that nothing in it constitutes investment advice.